# Audit Checklist: Does Central Configuration Reach Third-Party Claude Desktop Users?

Third-party (3P) deployments of Claude Desktop can receive settings from a bootstrap server, which delivers configuration to the app, and from MDM (device management) provisioning. Work through these checks after moving to v1.21459.0 or later.

- [ ] **Model configuration reaches Claude Code.** In v1.21459.0 (2026-07-14), model configuration delivered by bootstrap began to be forwarded to Claude Code sessions. Open a session and confirm that it reflects what the server delivers.

- [ ] **The model picker starts on the intended variant.** To make a model's 1M-context variant the default selection, use the `prefer1m` subfield of `inferenceModels`, added in v1.21459.0, and pair it with `supports1m`.

- [ ] **Each user has the right plugin marketplaces.** Version 1.19367.0 (2026-07-07) updated `allowedPluginMarketplaces`, a beta key, so that the bootstrap server could deliver it per user. Test a response that omits the key as well: the MDM-provisioned marketplaces should remain.

- [ ] **The environment policy shows in projects.** If the organization has a policy that hides Anthropic-managed environments, the projects environment picker has respected it since v1.21459.0.

- [ ] **Opt-in features are explicitly enabled.** The Chat tab and advanced file analysis became generally available in v1.21459.0, when `chatTabEnabled` and `chatAdvancedFileAnalysisEnabled` lost their Beta designation. That changed the label and left availability as it was, so an organization that wants either feature still has to opt in.